The **Scheduled tasks** view of a Claude Code project shows the scheduled tasks that were created from that project. A project is ongoing work that Claude coordinates across parallel cloud sessions. A cloud scheduled task, formerly a routine, is a saved prompt, one or more repositories, and a set of connectors that runs automatically. Cloud scheduled tasks in Claude Code are in research preview, so their behavior may change.